**Bulk catalog jobs come back with nothing to continue from**

An online furniture retailer rewrites thousands of buying guides with `claude-haiku-5-5` in a Google Cloud batch prediction job on Claude Models on Google Cloud (Google managed). Some guides hit the output limit. The developer planned to collect whatever marker each unfinished result held and feed those into a second job.

That marker would be a resumption token from Resumable Messages, the beta feature (header `resumption-2026-10-08`) that lets a later request continue a paused turn. Google Cloud batch prediction jobs are excluded in both directions. A request inside such a job is not given a token, and it cannot send one either.

So the first job yields no tokens to collect, and a second job couldn't submit tokens obtained elsewhere. Guides that need token-based continuation have to be requested, and resumed, outside a batch prediction job.